Some Claude Managed Agents setups cannot use a vault `environment_variable` credential, the cloud-environment feature that gives the agent's shell an opaque placeholder for a secret. A CLI may check the key's format locally and refuse the placeholder. The session may run in a self-hosted sandbox, which does not yet support these credentials. The call may depend on binaries on your host, or the secret may have to stay within your infrastructure. In each of these situations, keep the secret host-side by declaring a custom tool and executing it yourself.